`lib/anthropic.rb`, the `require_relative` list of the Anthropic SDK for Ruby, can conflict when newly generated code is synced in. The repository's CLAUDE.md gives the resolution: keep every hand-written `require_relative`, and take the generated side as it is, which includes its removals as well as its additions. Afterwards, check that the gem still loads:

```sh
bundle exec ruby -e 'require "./lib/anthropic"'
```